Conflicts between programs are a reason to speak to Anthropic support or the Anthropic account team when preparing an application. The company lists the programs that its organizations are using, because certain Anthropic access programs are incompatible with Enterprise Frontier Safeguards (EFS), which is in beta. One pairing is confirmed as allowed, namely EFS with the Cyber Verification Program.